**How is the "Give Claude the right context" course on Claude Academy laid out? Is there a test?**

The Claude Academy course "Give Claude the right context" is organized into four modules, in this order:

1. "Put a file in a request"
2. "Answers that point to their sources"
3. "Count, cache, and batch"
4. "Keep an agent inside its context window"

There is one test. After the final lesson, "Use the memory tool to save details your AI agent needs later", you reach the course quiz, listed at 10 minutes. It is labeled quiz 1 of 1, so the individual modules do not have quizzes of their own. The completion badge comes right after the quiz.